**Nothing runs until the next request goes out**

Picture a response in which Claude asked for a server tool, got no result for it, and also called the wait tool because a long build is running. With async tools on the Claude Messages API, an application usually sits on a wait call until a result is ready. Doing so here would leave the server tool idle for the length of the build, since the API executes the pending call only upon the following request. So in a `stop_reason: "tool_use"` response, answer the wait call without holding it whenever a `server_tool_use` or `mcp_tool_use` block lacks a result.